Identifying a prompt and presenting it to people are jobs for separate fields in the Model Context Protocol (MCP), version 2026-07-28. To tell one server-provided prompt template from another, a definition carries a unique identifier in `name`. For a readable label to display, it can add `title`. For an explanation that people can read, it can add `description`. Icons to show in a user interface go in the array `icons`, and the inputs that customize the prompt go in the list `arguments`. Those last four are all optional.

```json
{
  "name": "code_review",
  "title": "Request Code Review",
  "description": "Asks the LLM to analyze code quality and suggest improvements"
}
```